**Keeping a running token tally per task in Python**

To learn what Claude Opus 5.6 generates over a whole agent task, accumulate a counter after each Messages API response while no budget is in place:

```python
import anthropic

client = anthropic.Anthropic()
generated = 0

response = client.messages.create(
    model="claude-opus-5-6",
    max_tokens=4096,
    messages=[{"role": "user", "content": "Audit this repo for security issues."}],
)
generated += response.usage.output_tokens
```

Repeat the last line for every request in the loop. Thinking, tool calls and text are all included in `response.usage.output_tokens`. Adding the tokens of tool results appended between requests completes the baseline for setting `task_budget`, a beta feature.